**`event.delta.content.text` printed directly**

`event.delta.content.text` holds the text fragment inside an `event_delta` preview event in Claude Managed Agents (beta). A minimal Python loop on a thread stream opened with `event_deltas=["agent.message"]` can print it immediately, with no accumulator helper. Previews are best effort, so the loop also prints the text blocks of the buffered `agent.message`, which is the authoritative record.

```python
for event in stream:
    match event.type:
        case "event_delta":
            print(event.delta.content.text, end="")
        case "agent.message":
            print()
            for block in event.content:
                if block.type == "text":
                    print(block.text, end="")
            print()
```